**We run the Claude apps gateway on Kubernetes with an OpenTelemetry collector in the same cluster. Can I point the gateway at the collector's plain HTTP service address?**

No. The Claude apps gateway requires `https://` for each URL under `telemetry.forward_to`, and the only exception is a collector on the gateway's own loopback interface. That leaves two ways to reach an in-cluster collector.

One is to expose the collector over HTTPS at its own internal address and list that URL, for example `https://otel-collector.internal.example.com`.

The other is to run the collector as a sidecar, so the gateway reaches it over loopback, and set `CLAUDE_GATEWAY_ALLOW_LOOPBACK=1` in the gateway's environment. Without that variable, an `http://localhost:<port>` destination has its exports blocked with `ECONNREFUSED_SSRF`, and `http://127.0.0.1:<port>` or `http://[::1]:<port>` fails boot.